**Tool runner behavior at `schema_enforcement_failed`**

The tool runner in the Claude Python and TypeScript SDKs is a helper that runs Claude's tool calls. At `schema_enforcement_failed`, the schema mismatch stop reason on models later than Claude 5.5, it doesn't run the calls that stay in the response, apart from some exceptions. With an output format, it can raise the same error as `client.messages.parse()`: `pydantic.ValidationError` in Python, `AnthropicError` in TypeScript.